**`phone:update:common_area` and `phone:delete:common_area`**

`phone:update:common_area` is the Zoom Phone granular OAuth scope for both "Update common area" and "Update common area pin code", according to the granular scopes reference in the partner-built Zoom plugin of anthropics/knowledge-work-plugins. Its companion `phone:delete:common_area` belongs to the endpoint "Delete a common area". Each scope is listed in two forms:

```
phone:update:common_area:admin
phone:update:common_area:master
phone:delete:common_area:admin
phone:delete:common_area:master
```